Organizations on a Team or Enterprise plan whose users run Claude Desktop on macOS or Windows can have their endpoint detection and response (EDR) sensor monitor the virtual machine that Claude Cowork uses on each computer. Availability extends to Claude Desktop when it is connected to Microsoft Foundry, Amazon Bedrock, or Google Cloud Vertex AI. The capability, running an EDR sensor in Claude Cowork, is a beta feature.